A chess-analysis site handles only `text_delta` in its stream listener. With Claude reasoning before it recommends a move, the developer wants players to see that reasoning unfold under a "How I got here" heading, yet the listener has no branch for it.

Claude's thinking output has its own event types in a Messages API stream: `thinking_delta` and `signature_delta`. A streamed message can contain several content blocks, and `thinking` is a block type separate from `text` and `tool_use`. The listener therefore needs to recognize both thinking events alongside `text_delta`, keeping the thinking block apart from the move recommendation written in the text block.

The site's reconnect logic needs one adjustment too. A thinking block cut off by an interruption cannot be partially recovered, so streaming can resume only from the most recent text block.